**I assumed tool result clearing picks the biggest outputs and silently deletes them. Won't the model be left with unexplained gaps?**

Both assumptions are off. When the `clear_tool_uses_20250919` strategy activates on the Claude API, selection goes by age: the API automatically clears the oldest tool results, in chronological order. If an agent read a config file first, a log second and a test report third, the config file's contents are first in line.

The removal isn't silent either. Each cleared result is replaced with placeholder text indicating to Claude that the result was removed. This strategy belongs to context editing, which is in beta and requires the `context-management-2025-06-27` header.